**Before I rely on a Claude Science plugin, how do I check which websites it contacts and what terms its databases carry?**

Open the plugin itself in Claude. Depending on what your sidebar shows, the entry point is called either **Plugins** or **Customize**; use whichever one you have. Once the Claude Science plugin is open, you can see the websites it uses and the terms for its databases and software. To check the Pathways plugin, for instance, you would open Pathways there and read its sites and terms.